**Q: With the Zoom Meeting SDK on Android, I initialize the SDK first and check camera and mic permissions later, right?**

That is the reverse of the order in the Android Lifecycle Workflow guide of the Zoom plugin, a partner-built Claude plugin in Anthropic's knowledge-work-plugins repository. The guide's first step is app boot plus a permissions precheck, which covers the camera, the microphone and notifications as needed. SDK initialization is the second step, and the guide describes it as an `InitSDK`-style flow in the Android layer. The qualifier "as needed" matters, because the precheck is for whichever of those permissions the app requires. In the guide's six-step sequence, the permissions precheck is already done by the time the `InitSDK`-style flow runs.